A pediatric researcher expects that several teenagers in her multi-year trial will become adults before it ends. She wonders whether the protocol must say what happens to their consent at that point.

It should. In the NIH/FDA clinical protocol template supplied with the clinical-trial-protocol skill in Anthropic's anthropics/healthcare GitHub repository, Section 10.1.1.2, Consent Procedures and Documentation, instructs writers to "Address re-consent processes for children who become adults or emancipated during a study." The template also says 10.1.1.2 should be consistent with Section 5.5, Strategies for Recruitment and Retention, when describing consent plans and special considerations for children or other vulnerable participants. She describes the re-consent process in 10.1.1.2, covering both participants who become adults and those who are emancipated, and then checks that it matches what Section 5.5 says about these participants.